`getChatbotToken()` is the example function in the Zoom plugin's Team Chat skill (`build-zoom-team-chat-app`) that fetches a token for the Zoom Chatbot API. It base64-encodes `CLIENT_ID:CLIENT_SECRET`, sends the result in a Basic `Authorization` header to `https://zoom.us/oauth/token`, posts the form-encoded body `grant_type=client_credentials`, and returns the `access_token` field of the response.

```javascript
async function getChatbotToken() {
  const credentials = Buffer.from(
    `${CLIENT_ID}:${CLIENT_SECRET}`
  ).toString('base64');

  const response = await fetch('https://zoom.us/oauth/token', {
    method: 'POST',
    headers: {
      'Authorization': `Basic ${credentials}`,
      'Content-Type': 'application/x-www-form-urlencoded'
    },
    body: 'grant_type=client_credentials'
  });

  return (await response.json()).access_token;
}
```